**Postmortem (hypothetical): a malformed error report in a Claude tool loop**

**Background.** A Python service uses fine-grained tool streaming on the Claude Messages API (`eager_input_streaming` set to `true`), under which tool input is streamed unvalidated and can fail to parse. The service returns such input to Claude inside an `INVALID_JSON` wrapper.

**What happened.** A `make_file` call produced the unparseable text `{"filename": "poem.txt", "lines_of`. The handler built its wrapper this way:

```python
content = '{"INVALID_JSON": "' + raw_input + '"}'
```

The quotes inside `raw_input` were never escaped, so the wrapper was itself broken JSON.

**Why it matters.** A `tool_result` block's `content` is not required to be JSON. The wrapper is used because one key around the raw string leaves Claude no doubt that invalid JSON was received, and because it keeps the original input for debugging.

**Fix.** A JSON library now builds the wrapper, which escapes quotes and other special characters correctly:

```python
import json

def invalid_input_result(tool_use_id: str, raw_input: str) -> dict:
    return {
        "type": "tool_result",
        "tool_use_id": tool_use_id,
        "is_error": True,
        "content": json.dumps({"INVALID_JSON": raw_input}),
    }
```

The wrapper travels as a serialized string in `content`, and `is_error` is `true`.

**Follow-up.** Review found that the handler also fired for strict tool calls whose content block stayed open with the input cut short, which can happen even with fine-grained streaming on. Such a call must not be answered with an `INVALID_JSON` error result. The service now leaves it out of the next request, and it runs a strict tool only when the stop reason is `tool_use`.